`SKILL.md` is the file that defines a skill in the Claude for Financial Advisors plugin, and it lives at `skills/<skill-name>/SKILL.md`. It carries the same frontmatter the existing skills use, with the fields `name` and `description`. The contributing guide asks for a short description because the description is the trigger signal. Supporting material goes in one of two folders beside it:

```
skills/<skill-name>/SKILL.md
skills/<skill-name>/templates/
skills/<skill-name>/references/
```